**Why Claude Code keeps working during a slow MCP tool call**

After two minutes of waiting on a Model Context Protocol (MCP) tool call in the main conversation, Claude Code lets Claude move on, and the result is delivered once the call finishes. Calls issued from code in Code Mode get a longer wait of up to ten minutes, because the code needs the result. In both cases the call carries on as a background task, and the behavior is known as automatic backgrounding of long tool calls.